**Q: Live encoding with the Bitmovin plugin for Claude: RTMP only, correct?**

RTMP is just one of the options. The `bitmovin-encoding-live` skill in the Bitmovin plugin guides a user through creating and starting a Bitmovin live encoding, and it lists four choices: RTMP, redundant RTMP, SRT, or a custom-built template. That custom template is assembled from the user's free-text use case, meaning a description of the need written in the user's own words. On-demand content is handled by a separate skill in the same plugin, `bitmovin-encoding-vod`.